At the end of each month, Aiko prints two statements for her online ceramics shop and ticks off lines with a highlighter, hunting for the reason her books and her payment account disagree. The /close-month skill in the Claude for Small Business plugin does this comparison, known as reconciliation.

Claude compares what the accounting system recorded with what the payment system recorded, matches entries by amount and date, and lists whatever doesn't line up. Typical finds are missed settlements, missed deposits and fee mismatches. With the plugin installed and set up, Aiko starts the skill with a plain prompt:

```
Close out March for me. Reconcile my QuickBooks transactions against PayPal settlements, flag anything that doesn't match, and write the P&L narrative as a document I can send straight to my accountant.
```

Changes to the books remain for her and her accountant to decide.